# Design note: overlapping two CAs on a Claude Enterprise MCP tunnel

Moving a Claude Enterprise MCP tunnel to a new certificate authority (CA) is arranged so that the old and new CAs are both registered for a while. This note covers installs where the operator supplied the server certificate, which is the `tls.crt` that the tunnel's proxy serves.

**The constraint.** Revocation takes effect at once. Any install still relying on a revoked CA has its requests fail immediately, and they keep failing until an Owner adds that CA back or the operator replaces it.

**The sequence.** Revocation is the final action. Before it come six others: noting the old CA's fingerprint, creating the new CA, adding it to the tunnel, deploying a certificate it issued, ending service of the old certificate, and testing the tunnel.

**Register, then deploy.** The new CA is added to the tunnel, with an Owner's help, ahead of any certificate from it going into service. After that, every install gets its server certificate renewed from the new CA, and the new `ca.crt` is the file used to check that certificate.

**Test, then revoke.** The test is a tool call through the tunnel, made once each install serves the new certificate. A passing result is the condition for asking an Owner (Owner or Primary Owner) to revoke the CA that carries the old fingerprint. That is done under **Certificates** on the tunnel's page, reached from **Organization settings > Tunnels** in claude.ai.

A tunnel holds at most two CAs, so room for the incoming one has to exist before the overlap begins.